**What to do when the Claude API turns down a credit token**

An application has had a request refused, retries it with a credit token during fallback to another model, and the Claude API does not accept the token. The way forward is a sequence of attempts, each one simpler than the one before. On Claude Platform, this step-down approach is how an application recovers from a rejected fallback credit retry.